Loading a page, reading it, clicking, and capturing a screenshot are separate actions, and Claude Platform exposes them as separate member tools: `navigate`, `read_page`, `left_click`, and `screenshot`. You don't list them one by one in a request. Anthropic defines them together as a client toolset, meaning a group of tools whose calls your application runs. The group holds 27 members by default and gains another four once optional members are enabled. It is the browser use tool, switched on by this single item in `tools`:

```json
{"type": "browser_toolset_20260801"}
```